**On-call runbook: an AKS workload cannot get a Claude API access token**

*Scope.* This runbook covers pods on Azure Kubernetes Service (AKS) that use Entra Workload Identity. These pods trade a Microsoft Entra token for an Anthropic access token at `POST /v1/oauth/token` through Workload Identity Federation.

*Symptom.* The exchange returns `401` with error type `authentication_error` and the message `Authentication failed`. That response is opaque and does not name the failed check.

**Step 1. Read the deny reason.** Open the Claude Console's authentication history page at `https://platform.claude.com/keys/workload-identity?tab=history`.

**Step 2. Decode the token that Entra issued** and go through the four most common Azure-side causes:

1. The `iss` claim differs from the `issuer_url` registered on the federation issuer, the Anthropic record of your tenant's Entra issuer.
2. The token lives longer than the issuer's `max_jwt_lifetime_seconds` permits.
3. The `aud` claim differs from the `audience` in the federation rule, the record that matches token claims to a service account.
4. The rule matches on a claim that is absent from the token.

**Step 3. If the token is v1.0 and the configuration was written for v2.0,** causes 1, 3 and 4 can all apply. Four settings change with a v1.0 token:

- The issuer is `https://sts.windows.net/<TENANT_ID>/`.
- The **Token issuer** selector in the **Connect workload** wizard should be **v1 (sts.windows.net)**.
- The `aud` value is the identifier URI that was passed as `resource`.
- The calling identity's client ID is in `appid` rather than `azp`.

Leave the `oid`, `sub` and `tid` matches alone during this correction. Those three claims hold identical values in both token versions, and the remainder of the setup stays as it is.

**Step 4.** Repeat the exchange from the pod after each change.